**Q: I'm pretty new to Zoom's API. I want to pull a meeting's archived files, see the overall list of archived files, and change whether a file gets deleted automatically. What do I ask for?**

The Zoom plugin in Anthropic's knowledge-work-plugins repository has a granular OAuth scopes reference that covers all three endpoints.

Getting a meeting's archived files takes `archiving:read:archived_files` or `archiving:read:archived_files:admin`. Updating an archived file's auto-delete status takes `archiving:update:archived_file_auto_delete_status` or its `:admin` variant.

Listing archived files is the odd one out. The reference shows no unsuffixed form for it, only `archiving:read:list_archived_files:admin` and `archiving:read:list_archived_files:master`.